A freelance photographer takes payments through PayPal and Square and wonders whether that is enough for a look at her coming months. For the cash-flow-snapshot skill in Anthropic's Small Business plugin, it is. The skill requires one or more of these: a ledger MCP connector (MYOB, NetSuite, QuickBooks, Xero or Zoho Books), a PayPal, Shopify, Square or Stripe MCP connector, or a file upload as a CSV fallback.

Claude is told to check which connectors are live and pull from every one of them in one batch, so both of her accounts would be read. If no connector were live and no file attached, Claude would ask her to connect a source or upload an income/expense CSV. The output notes which sources were used, because that affects how wide the confidence band around each estimate is.